The founder of a smart-contract auditing shop, verified by Anthropic for access to Claude Mythos 5.2, needs a price to quote per project. A typical project sends 5 million tokens and gets 1 million back, and so far he has quoted from instinct.

Claude Mythos 5.2 is billed per million tokens (MTok):

| Item | Rate |
| :-- | :-- |
| Input | $8 |
| Output | $40 |
| 5-minute cache write | $10 |
| 1-hour cache write | $16 |
| Cache read | $0.20 |

Without prompt caching, his project costs $40 for input and $40 for output, $80 in total. The Batch API takes 50% off both input and output, so the same project submitted that way costs $40. If he uses prompt caching for repeated contract code, the three cache rates belong in the estimate too.